Codes 1002 and 1017 from the Zoom Cobrowse SDK both have names that end in IN_PROGRESS, and they differ in the action that is named. For 1002 the action is connecting, giving SESSION_CONNECTING_IN_PROGRESS; for 1017 it is canceling, giving SESSION_CANCELING_IN_PROGRESS. The zoom-cobrowse-sdk skill, a reference skill in the Zoom plugin for Claude, supplies these names and classes both codes as session errors.